**What Claude reads after a 60-second wait**

Assume a background test run is in progress and a `wait` call was held, or left unanswered, for its full 60-second limit. Anthropic's Python async tool loop for the Claude Messages API replies "No news. The wait ended after 60 seconds.", counting whole seconds with `held_seconds = int(time.monotonic() - hold_start)`. Had a late result been collected from a finished background call, the reply would be "A result arrived." With no collected result and nothing running, it would be "No call is running." Several `wait` calls in one response all get the identical text, which is stored in the variable `wait_answer`.